Each patient in a dermatologist's planned study either succeeds on treatment by six months or does not. She asks which numbers she must gather to justify her enrollment target. A yes-or-no outcome like this is a binary endpoint, and the clinical-trial-protocol skill in Anthropic's anthropics/healthcare repository spells out its inputs in Section 9.2 (Sample Size Determination).

The protocol states the expected proportion in the control group (P1), based on 2-3 similar trials, and the expected proportion in the treatment group (P2), also supported by similar trials. It calculates the absolute difference, P2 - P1. If she expects 0.40 on control and 0.60 on treatment, that difference is 0.20. The test is a chi-square test or Fisher's exact test, typically with two-sided alpha 0.05 and power 0.80. Allocation is 1:1 unless another ratio is specified.